Deliberately following or intimidating someone, stalking, and unwelcome touching or sexual attention are all unacceptable at Code with Claude 2026. So are sustained disruption of sessions or activities, harassing photos or recordings taken without consent, and lewd, sexually explicit or obscene language, gestures or imagery in public spaces. Clothing or behavior that is provocative, offensive or unsuited to a professional setting falls under the same heading, along with offensive spoken or written remarks about listed personal characteristics like gender or disability. These behaviors appear under "Unacceptable Behavior" in the Code with Claude Code of Conduct.